An application that wants a record updated, a file written or an email sent needs more from Claude than a description of the step. A description changes nothing outside the conversation; some code has to perform the action. The Claude API provides tool use for this purpose. With a user-defined tool, Claude returns a `tool_use` block holding the tool name and arguments, the application performs the action, and it reports the output in a `tool_result` block.